To attach a public certificate authority (CA) certificate to a tunnel through the Claude API, send a `POST` request to `/v1/tunnels/{tunnel_id}/certificates`, putting the tunnel's ID in place of `{tunnel_id}`. This operation is named Create Tunnel Certificate. Because it sits inside the Tunnels API, a research preview, changes can arrive with no deprecation period beforehand.